**If I run a command with `claude --bg --exec`, Claude reads the output and reacts to failures, right?**

No, Claude isn't involved. A background shell job in Claude Code runs the command in place of Claude: no model is invoked, and the output isn't sent to any session. That holds whether you start it from the shell or by typing `!` first in the dispatch input of agent view, the research-preview screen opened with `claude agents`.

```bash
claude --bg --exec 'pytest -x'
```

What you get is a PTY-backed job, meaning one that runs on a pseudo-terminal. It appears as its own row in agent view, and the row's status is the most recent line of output from the command, so you can follow progress at a glance.